**A truncated response that still acted on the page**

Picture a browser agent whose response hits `max_tokens` shortly after Claude wrote a click. If that click had already begun during streaming, it lands on the page, yet its result never gets to Claude. The same happens when your own loop stops before the turn finishes. This is the risk of early start, a tool runner option for the beta browser and computer toolsets in the Python and TypeScript SDKs. Leave it off, and the runner holds each turn's calls until Claude's response ends.